**Q: If we get the technology right, isn't an AI transformation at a retail company basically done?**

A: Not according to Anthropic. Its Enterprise AI Transformation Guide for Retail states that technical solutions alone cannot drive transformation, and that people, processes and workflows must evolve alongside the technology. The guide makes this point right after listing the stakeholders whose support a retailer needs, from executive leadership down to frontline staff such as store associates and customer service representatives, who it says will ultimately determine whether AI tools succeed or fail. A working technical solution is therefore one part of the job in the guide's account. The way teams work, and the processes they follow, have to change with it.